**My key works fine in Git Bash, and IT set Claude Desktop to use Git's `ssh.exe`. So why can't Claude Desktop find the key?**

Git Bash and Claude Desktop may be looking in different folders. When Claude Desktop on Windows connects an SSH remote session through an OpenSSH client that isn't Microsoft's, including a per-user copy of Git for Windows, the client uses the `.ssh` folder of your Windows profile. Git Bash can use another folder, so a key or a `known_hosts` entry that works there can be missing for Claude Desktop. Check that both are in your profile's `.ssh` folder.

System-wide settings come from a different place too. The client reads `etc\ssh` under Git's folder, not `%ProgramData%\ssh`.